# How to Take Inventory in Claude Managed Agents Using Only GET Requests

To learn which agents, sessions and output files exist, a short bash script of `GET` calls is enough. Managed Agents calls use the beta header `managed-agents-2026-04-01`.

```bash
HEADERS=(
  -H "Content-Type: application/json"
  -H "x-api-key: $ANTHROPIC_API_KEY"
  -H "anthropic-version: 2026-10-21"
  -H "anthropic-beta: managed-agents-2026-04-01"
)

# Agents
curl https://api.anthropic.com/v1/agents "${HEADERS[@]}"

# Sessions, then one session in detail
curl https://api.anthropic.com/v1/sessions "${HEADERS[@]}"
curl https://api.anthropic.com/v1/sessions/$SESSION_ID "${HEADERS[@]}"

# Files for that session
curl "https://api.anthropic.com/v1/files?scope_id=$SESSION_ID" \
  -H "x-api-key: $ANTHROPIC_API_KEY" \
  -H "anthropic-version: 2026-10-21" \
  -H "anthropic-beta: managed-agents-2026-04-01"
```

**Agents first.** An agent is the definition that holds fields such as `model` and `tools`. The listing has no body and uses the common headers.

**Sessions next.** Pick a session from the list, set `SESSION_ID`, and fetch its details.

**Files last.** The `scope_id` parameter ties the listing to one session, which is how you find what the agent wrote to `/mnt/session/outputs/`.

Keep the method in mind when editing the script, because each of these paths does something else under another verb:

| Path | With `GET` | With another method |
|---|---|---|
| `/v1/agents` | Lists agents | `POST` with a JSON body creates an agent |
| `/v1/sessions/$SESSION_ID` | Fetches details | `DELETE` deletes the session |
| `/v1/files` | Lists a session's files, given `scope_id` | `POST` with `-F "file=@path/to/file.txt"` uploads a local file |

The upload differs from the file listing in its headers too: it sends `x-api-key` and `anthropic-version: 2026-10-21` and omits `anthropic-beta`. Interrupting a session is also outside this script, as it takes a `POST` of a `user.interrupt` event to `/v1/sessions/$SESSION_ID/events`.